# How to finish an outstanding read in `/pre-meeting`

Claude for Financial Advisors is an Anthropic plugin, and its pre-meeting skill gathers client data through `source-extract` subagents, each querying one connected system. The skill requires every such read to be finished within the turn. These are the steps it sets for Claude.

1. **Spot the unfinished read.** It qualifies if its dispatch errors, if it is refused because the concurrent-subagent limit is reached, if it returns `CANNOT CALL`, or if it has not come back by the time the turn would otherwise end.
2. **Set aside the cases that do not qualify.** The research-platform read has its own rules. An `IDENTITY MISMATCH` is not outstanding, because it is a question about which household is meant. A `PARTIAL` return is used as far as it goes and is not re-read: filled fields go in as returned, and unfilled ones are marked "— pending [connector]" with the reason given. Such a read stopped either because going on would take a write, which no read in the skill makes, or because every call errored and would do so again.
3. **Check for provider files.** Before the first call, list `${CLAUDE_PLUGIN_ROOT}/providers/`. If it holds a folder named for the system, read every file in it and follow it for the whole read, as the dispatched read would have.
4. **Do the read inline.** Use the same system, the tools found for it, the same schema and the same window. Dispatching the same read again fixes none of these failures.
5. **Enter the result** in the prep doc exactly as a returned block would be entered.

The skill gives its reason in these words: "a slower prep doc is the fallback, a half-built one never is."